**A 400 error when all tools are deferred**

If a Claude API request comes back with a 400 error after its tools were set up to be offered later, check whether any tool is left undeferred. A request in which all declared tools are deferred can fail this way. The fix is to declare one or more tools without deferral. This error is recognizable because it names the setting involved, `defer_loading`, which hides a tool from Claude until something refers to it.